**Why running runners can lose their egress rule**

Claude Code self-hosted runners on a Linux VM can end up with no outbound restriction at all, even after the egress rule for the self-hosted Agent Proxy (public beta) was loaded. This happens when the VM's general nftables service starts or reloads and its config doesn't include the rule. An inactive installation carries the same risk. To prevent it, put `include "/etc/claude-runner-egress.nft"` as the last line of that service's config, for example `/etc/nftables.conf`, ahead of loading the rule. The step applies whenever `nftables.service` is installed.